A school newsletter generator asks Claude for a fundraising chart. Claude's reply says the image was saved, yet the developer can't find a reference to it in the text. With the Claude API's code execution tool, Claude's sandbox for commands and files, the reference lives in the tool result.

Each file that Claude saves to its output directory, `$OUTPUT_DIR`, gets an ID there. Files written elsewhere aren't returned. To collect the IDs, look through `response.content` for `bash_code_execution_tool_result` blocks, confirm the inner content is a `bash_code_execution_result`, and read each `file_id` in its `content` list. In the Python SDK:

```python
def extract_file_ids(response: Message) -> list[str]:
    file_ids: list[str] = []
    for item in response.content:
        if item.type == "bash_code_execution_tool_result":
            content_item = item.content
            if content_item.type == "bash_code_execution_result":
                for output_block in content_item.content:
                    file_ids.append(output_block.file_id)
    return file_ids
```

The Files API accepts these IDs for downloading.